One illustrator's work and workflows serve as the worked example when Claude Academy's AI Fluency for Creative Work course shows its analytical flow from start to finish. A learner looking for that demonstration, in which an articulated practice is analyzed and turned into decisions about AI use that vary from piece to piece, will find it in the video of the "Putting It All Together" lesson.